**Comparing a workspace limit with the organization's limit**

You can compare a Claude API workspace's limit with its organization's limit inside a single List Workspace Rate Limits response, because every limit item includes the organization-level number for that limiter type as a reference. Code that reads it should handle `null`, which appears when the organization has configured no limit of that type. The reference number sits next to `value` in the WorkspaceRateLimitValue object, under the name `org_limit`.